**Q: I generated an API key in the AWS Console for Claude Platform on AWS. Where does it go for the `ant` CLI? Any gotchas?**

The `ant` CLI takes an AWS Console key in one of two ways: set the `ANTHROPIC_AWS_API_KEY` environment variable, or pipe the key to the `--aws-api-key-stdin` flag. It then uses the key instead of signing requests with your AWS credentials.

The gotcha is the region. The key works only in the region where it was generated, so the region you give `ant` has to match. For a key generated in `us-east-1`:

```sh
export AWS_REGION=us-east-1
export ANTHROPIC_AWS_WORKSPACE_ID=wrkspc_...
export ANTHROPIC_AWS_API_KEY=...
ant models list
```

Use `ANTHROPIC_AWS_API_KEY` for this key, not `ANTHROPIC_API_KEY`, which holds a Claude Console key and takes precedence over AWS settings.